While logging the pieces he pulls out of Claude's tagged replies, a backend developer named Kwame notices that each piece starts and ends with a line break. He is about to write a cleanup loop of his own.

The Python helper from the Claude Cookbook recipe "Prompting Claude for JSON mode" (March 3, 2024) already has an option for that:

```python
import re

def extract_between_tags(tag: str, string: str, strip: bool = False) -> list[str]:
    ext_list = re.findall(f"<{tag}>(.+?)</{tag}>", string, re.DOTALL)
    if strip:
        ext_list = [e.strip() for e in ext_list]
    return ext_list

clean = extract_between_tags("athlete_name", message, strip=True)
```

Here `message` is the text of Claude's reply. The `strip` parameter is optional and defaults to `False`, which leaves matches exactly as found between the XML tags. When Kwame sets it to `True`, `.strip()` runs on every extracted match before the list is returned.